**Q: What do I actually have to build in AWS to keep Enterprise Frontier Safeguards data in my own S3 bucket?**

Three things, all in your own AWS account: the Amazon S3 bucket, an AWS KMS key, and IAM roles. Customer-owned storage is the part of Enterprise Frontier Safeguards (EFS, in beta) that keeps a workspace's Sealed Safety Data in a bucket you own. The bucket holds the data, the KMS key encrypts what Anthropic writes, and the roles give Anthropic access.

How many steps this takes depends on your tooling. If you use CloudFormation or Terraform, a single file creates the bucket, the key and the roles together. If you provision with your own tooling instead, you create each of the three yourself.